**Q: I'm new to this. What information should I have ready before asking Claude to run the ASC 845 swap repricing skill in TRES Finance?**

The tres-asc845-swap-reprice-skill in the TRES Finance plugin for Claude Code needs two inputs from you. One is the target ERP account, meaning the clearing account to zero out, such as "Swaps Clearing Account". The other is the transaction scope, given either as a date range (`timestamp_Gte` / `timestamp_Lte`) or as specific transaction hashes. You must also approve before any mutations, the GraphQL calls that change data, are executed.

The skill asks three further questions: which activity tags to filter by (optional), which currency to use (the default is USD), and whether to run in dry-run mode, which only previews, or in execute mode.